Local file access is all a student needs to use every feature, and no storage connector has to be set up first. A feature that lacks its connector switches to a manual method, for example having the user paste a document, so that nothing breaks without notice. Students who do want to save notes, flashcard decks and outlines to Dropbox, Box, SharePoint or Google Drive have that option. This is how document storage is handled by the law-student plugin from Anthropic's claude-for-legal repository.